**Q: I cover AI startups and want Together AI, Character.ai and Runway ML in my digest. If the names I know them by fail in S&P Global's lookup, what should I enter instead?**

Use their legal entity names. The funding-digest skill in the S&P Global plugin, in Anthropic's anthropics/financial-services repository, notes that brand names usually work but some don't. It describes a common pattern of "[Brand] AI" mapping to "[Legal Name], Inc." and gives your three companies as examples. Together AI is "Together Computer, Inc.", Character.ai is "Character Technologies, Inc." and Runway ML is "Runway AI, Inc." For other companies, the alias table in the skill's file `references/sector-seeds.md` lists known mismatches.